**Advice that arrives on an event stream**

An engineer reading the event stream of a Claude Managed Agents session may find thread events that carry advice from an advisor model. That is the normal delivery route in Managed Agents, which uses it in place of the `advisor_tool_result` blocks known from the beta advisor tool in the Claude API. To make an agent produce such advice, the engineer edits the agent's configuration and leaves its tool definitions alone. The entry to add is `advisor`, inside the `multiagent` block:

```
"advisor": {"type": "enabled", "model": ...}
```